**Provider checks on `allowed_domains` and `user_location`**

`allowed_domains`, `user_location.country` and `user_location.timezone` face checks in Claude Managed Agents (beta header `managed-agents-2026-04-01`) that depend on the search and fetch providers. The API rejects an `allowed_domains` item that Anthropic's crawler is not allowed to access. It rejects an unsupported country with a message ending in `user_location.country: not a country the search provider supports`. It also rejects a time zone that is not a valid IANA name. These checks run on agent create and update, and on session create or update requests that supply `tools`.